**Keeping your agent from looking like an Anthropic product**

Partners shipping an agent on the Claude Agent SDK should maintain a brand of their own, so that the product does not seem to be Claude Code or anything else from Anthropic. That rules out visuals imitating Claude Code, ASCII art carrying Claude Code branding, and two names in particular: "Claude Code Agent" and "Claude Code." Anyone unsure about compliance can contact Anthropic's sales team at https://www.anthropic.com/contact-sales.